**Error handling alone misses declined requests**

Wrapping a Claude Messages API call in error handling does nothing for the case where Claude declines to answer. The request was processed successfully, the status is HTTP 200, and the signal sits inside the response body. Two fields describe what happened. The `stop_details` object names the policy category that was triggered, and the `stop_reason` field holds the value returned by the safety classifiers, which is `refusal`.